**Procurement says there are two ways to get Claude on Google Cloud and asked me which suits our image-inspection agent. Aren't they interchangeable?**

For vision, meaning image input, they differ. Claude Models on Google Cloud (Anthropic managed) offers vision through both the Messages API and Claude Managed Agents, and no base64-only restriction is noted for it.

Claude Models on Google Cloud (Google managed) lists vision for the Messages API alone. It takes only base64-encoded image sources, and its request size limit is lower than the Claude API's.

If your agent is built on Managed Agents, the Anthropic-managed offering is the one that lists vision for it. Model choice won't settle the question, since both offerings cover all Claude models for vision.